**Test plan: the tool loop of a Claude agent with thinking enabled**

Scope: the client layer that sends Claude API requests, runs tools and returns results. Each case states the platform behavior that justifies it.

**Case 1: parse a mixed opening response.** Send a tools configuration and a user message that calls for a tool. On this first turn Claude produces thinking, a text response and a tool use request. Pass if the client stores all three kinds of block and does not assume that the first block is text.

**Case 2: round-trip the thinking block.** Build the follow-up request containing the `tool_result`. Pass if it holds every block from the opening turn and the thinking block that accompanied the tool request is identical to the one received. Shortening, reformatting or omitting that block fails the case.

**Case 3: keep the signature through storage.** Save the conversation, reload it and rebuild the request. Pass if the thinking block's signature survives. The API establishes that thinking blocks are authentic by means of cryptographic signatures, and the signature has to travel with the block when tool results are posted.

**Case 4: accept a reply without thinking.** Run with interleaved thinking off. Claude then responds to tool results with text only and thinks again only after a new `user` turn outside the tool use cycle. Pass if the missing thinking block raises no error.

**Case 5: accept thinking after a tool result.** Interleaved thinking allows reasoning between tool calls and after results arrive. Adaptive thinking brings it automatically, while manual extended thinking supports it on a per-model basis. Run this case with adaptive thinking, and pass if the additional thinking blocks are handled.